After trying a review agent on a toy project in a notebook, Mei wants to aim it at her company's much larger inventory service. She wonders whether to copy the notebook's limits on turns and spending into the scheduled job.

She should not. In the Claude Cookbook's scheduled repository reviewer, a Python recipe on the Claude Agent SDK, two bounds limit each run: `max_turns` caps the agent loop and `max_budget_usd` caps the spend. The values in the notebook's cells are sized for the three-file sample repository, with headroom above what the recorded runs cost.

The companion script, `scheduled_review.py`, keeps its own bounds at the top of the file, and its defaults leave headroom for a real repository. Mei starts from those defaults and edits them there if needed. A run that exceeds a bound prints `REVIEW-RUN-INCOMPLETE` and exits 1, and the fix is a config change.